Halfway through building a note-taking app's plugin host, Mateo sees his first message to a local server come back successfully, with a list of versions in it. His code still runs the old handshake afterwards out of habit, and he wonders whether it should.

It should not need to. Mateo's app is a Model Context Protocol (MCP) client on the stdio transport, specification 2026-07-28, and that first message is the `server/discover` probe. When the server answers with a `DiscoverResult`, the server is modern, meaning it uses per-request metadata rather than the legacy `initialize` handshake. The client's next step is to read `supportedVersions` from the result, select a version that both sides support, and continue. Mateo compares that list with the versions his app implements, picks a shared one, and keeps `initialize` for servers that the probe shows to be legacy.